A platform teammate sends Ibrahim two things: the address of an internal service that Claude Code can connect to, and an access token. The note says that every request must carry the token. Ibrahim knows how to register the address but cannot see where the token belongs.

The service is a remote HTTP MCP server, meaning it uses the Model Context Protocol to give Claude Code access to a tool or API. The `claude mcp add` command accepts a `--header` option, and a Bearer token goes there as an `Authorization` header:

```bash
claude mcp add --transport http secure-api https://api.example.com/mcp \
  --header "Authorization: Bearer your-token"
```

In this example `secure-api` is the server's name and `https://api.example.com/mcp` is its URL. Ibrahim swaps in his own name and address and replaces `your-token` with the token he received. The `--transport http` flag selects HTTP, the recommended option for remote MCP servers in Claude Code.